**A checkpoint is signed, so an older copy is still trustworthy. What's the harm in my HTTP layer serving one from its cache?**

An old checkpoint reports an old tree size. The Access Transparency log (beta) publishes a new checkpoint each time it grows, so a stale copy conceals the current size, and recently served events appear not to be covered by the log. Never cache the response of `GET /v1/compliance/transparency_log/checkpoint`. It arrives with `Cache-Control: private, no-store`, the same header used for proofs, keys, partial tiles and errors. Durably saving the last checkpoint you verified is a different matter, and you should do it: that copy is the starting point for a consistency proof, not a substitute for fetching the latest one.